An HR business partner at a logistics company describes a planned dismissal to Claude and wants a ready-to-use checklist for the day itself. Her company's general counsel uses the same plugin, and she wonders whether they would get the same treatment at this step.

That depends on how each user's role is configured. The termination-review skill in Anthropic's employment-legal plugin, from the claude-for-legal repository, has a consequential-action gate. Before producing a "Go" recommendation or a term-day checklist marked ready, it tells Claude to read the `## Who's using this` section of this file:

```
~/.claude/plugins/config/claude-for-legal/employment-legal/CLAUDE.md
```

Claude checks whether the Role recorded there is **Non-lawyer**. If it is, the gate applies and Claude asks about attorney review before giving a go-ahead. The skill's stated reason is that terminating an employee has legal consequences.